**Q: When our staff ask Claude Desktop about meetings on a certain day through the Microsoft 365 connector, the dates seem to be treated as UTC. Is there a setting to use local time?**

Yes, add the `MailboxSettings.Read` permission. It lets the Microsoft 365 connector read the member's mailbox time zone, so that dates in requests follow the member's local time rather than UTC.

This permission isn't one of the eight Default permissions, so it isn't selected when you first open the card. An administrator selects it under **Access** on the **Microsoft 365** card of the Claude for Government Config page, and it must also be added and approved on the Microsoft Entra app registration as a Microsoft Graph delegated permission.